In the "Absent is not zero" file of Anthropic's Small Business plugin, a summary object, meaning the precomputed totals that a connector returns alongside its data, is "a convenience, not a source." When a payload contains both a summary and the rows it was computed from, the plugin's skills are told to total the rows themselves. The file's reason is that several connectors ship summaries that contradict their own rows.